At a board meeting of a land trust, a member asks whether the staff's work in Claude will end up training future models, and whether paying a charity rate changes the answer. The operations lead has to reply by Friday.

Claude for nonprofits runs on the Team and Enterprise plans, so the policy for those plans is the one that applies. By default, Anthropic does not use data from Team or Enterprise accounts to train models. An account at nonprofit pricing is still a Team or Enterprise account and falls under the same default.

In her reply, the operations lead keeps the words "by default," since that is how the policy is stated. She also refers the board member to Anthropic's Privacy Center and Trust Center, where more information is available.